**Looking for a script in a trace viewer**

An engineer at a freight company watches traces for an agent that compares carrier quotes. The agent is built on Claude Managed Agents (beta header `managed-agents-2026-04-01`) with async tools, where scripts make tool calls. He wants one bar in the trace that shows how long a script ran. He finds bars for turns and for some calls, finds none for the script, and suspects broken tracing.

The missing bar is expected. OpenTelemetry spans, the timed units of work in a trace, are supported with async tools, but a script has no span of its own. His dashboard should be built on the spans that exist. A turn span covers one period of the `running` status. A call that the API runs has its span under the turn span in which it runs, while a call that has no event gets no span.